**Isn't SEP-1303 a breaking change to MCP? It moves invalid arguments into a different error category.**

No. SEP-1303 (Model Context Protocol proposal, created 2025-08-05, status Final) describes itself as backwards compatible: the protocol structure stays as it was, and the proposal only clarifies behavior that was ambiguous. The 2025-06-18 tools specification treated "invalid arguments" as a Protocol Error (a standard JSON-RPC error) while treating "invalid input data" as a Tool Execution Error (a tool result with `isError: true`). SEP-1303 resolved the overlap by merging both under "input validation errors" and reporting them as Tool Execution Errors. Later protocol changes don't appear in the SEP, so consult the current MCP specification and its changelog for binding requirements.